Python developers who see `AsyncAnthropic` or `@beta_async_tool` may assume that these are how Claude keeps working while a slow tool runs. Those names concern async functions in the application's own code, which is a separate matter. On the Claude Messages API, letting Claude continue during a slow call comes from answering it with `status: "running"` and sending another `tool_result` later, the unrelated feature known as async tools.